**Q: I set a channel so Claude only answers when mentioned. To undo it I just send `"reply_mode": null` like the other fields, yes?**

That field is the exception. In the Claude Tag API (beta, Claude Enterprise plans), `reply_mode` can't be cleared, so send `{"type": "automatic"}` instead:

```json
{"settings": {"reply_mode": {"type": "automatic"}}}
```

The `reply_mode` setting controls when Claude replies in a Slack channel. It has four values: `{"type": "automatic"}`, `{"type": "mention_only"}`, `{"type": "always_awake"}`, and `{"type": "thread"}`. Post the body to `/v1/organizations/claude_tag/slack_channels/$CHANNEL_ID`, using the channel's `slch_` ID. Some settings values aren't available in every channel or organization.